Someone learning Claude Managed Agents in Anthropic's "Ship Your First Managed Agent" workshop does not write the code. They paste a single prompt for each part, let Claude Code produce the implementation, and then chat with the resulting agent. The instructions that set Claude Code up for this arrangement live in the workshop's project file, `ship-your-first-managed-agent/CLAUDE.md`, inside the anthropics/cwc-workshops repository on GitHub.